# Worked example: refreshing a warehouse after the November 2026 analytics fixes

An analyst has copied Claude Enterprise Analytics API data daily for November 15 through 22, 2026. Three undercount fixes can change figures already pulled, and each has its own first day in UTC. None recounts earlier days.

**Step 1: web searches, from November 17.** In List User Activity, the top-level `web_search_count` used to leave out some searches because it did not count every search tool Claude uses in chats. It now includes them, with most additions coming from Chat and Cowork unified. The analyst pulls November 17 through 22 again and leaves November 15 and 16 alone.

**Step 2: connectors, from November 19.** In Get Connector Usage, `individual_auth_distinct_user_count` and `managed_auth_distinct_user_count` omitted connector users in chats reached by the session counting change (the new rule for when a chat counts as a session). For most organizations, most of those users are now included. Refreshing November 19 through 22 may raise values or replace `null` with a number.

**Step 3: projects, from November 20.** This fix was scheduled for November 24, 2026, so the refresh waits until it is live. Get Chat Project Usage then counts most messages it had missed, such as ones sent after a chat moves into a Cowork cloud session. `message_count`, `distinct_conversation_count` and `distinct_user_count` can rise, and additional projects can appear.

**Step 4: project-filtered activity, from November 20.** List User Activity with `project_id` can show higher `message_count` and `distinct_conversation_count`, a later `last_activity_date` and more users. A user's filtered chat `message_count` may exceed the unfiltered one, because without the filter some of these messages are counted in `chat_cowork_unified_metrics.sessions.message_count`.